**Reference card: what each kind of edit does to a stored `multiagent_20261001` block**

For a Claude Managed Agents (beta) agent, the `multiagent` block holds multiagent settings, and its `workflows` member governs dynamic workflows. When the agent already has the `multiagent_20261001` type, every part of an `agents.update()` falls into one of four outcomes.

| What the update does | Outcome |
|---|---|
| Has no `multiagent` key | Keep: the full block is untouched |
| Omits a key inside a same-type block | Keep: the stored value stands |
| Sends an object with its stored `type` | Merge: level by level |
| Sends a key as `null` | Reset: that key and all keys inside it take their defaults |
| Sends a `predefined_agents` list | Replace: the stored list is overwritten |
| Sends a member with a different `type` | Replace: the whole member |
| Changes the block's type | Replace: the whole block |

Merging has one requirement. Every object in the update carries its `type`, even when the purpose is to change a single key deep inside it.

The reset row is easy to misread as "off". The default for `workflows` is enabled, so `workflows: null` leaves dynamic workflows on.

The replace rows decide how much has to be resent. Adding a fourth agent to three that are already in `predefined_agents` means sending all four. Flipping a member from `disabled` to `enabled` is a change of `type`, so that member's `inline_agents` and `predefined_agents` go in the same update.

SDK types exist for the block: `BetaManagedAgentsMultiagent20261001Params` in Python and TypeScript, with Python needing 1.13.0 or later.